**`thread.messages` decides how to retry a failed call**

`thread.messages` shows whether a message thread (beta, Anthropic TypeScript SDK) kept your message after `send()` or `stream()` failed. If the array is longer than it was before the call, the message was kept. Retry with `send()` and no messages, since sending the message again would repeat it. If the length did not grow, make the same call again.

```ts
const message = { role: 'user', content: "It's been two weeks." } as const;
const before = thread.messages.length;
try {
  await thread.send(message);
} catch (err) {
  if (thread.messages.length > before) await thread.send();
  else await thread.send(message);
}
```